Citation metadata on `text` blocks is omitted from Claude Compliance API local session transcripts, the records of sessions that run on users' machines in Claude Enterprise organizations. An example is the set of source citations on an answer that draws on web search results. The messages endpoint still returns the block's text, and the block carries `truncated` set to `true`.